Everything in a ski-resort lift-status bot lives in `europe-west1`, and its operator would like the Claude calls to go to that exact location too. He also hopes to upgrade the model next season.

Claude Models on Google Cloud (Google managed) handles the first wish with a regional endpoint, which sends requests only to the region named. This type exists for single-region data residency or strict compliance mandates. The host pattern is `{region}-aiplatform.googleapis.com`, here `europe-west1-aiplatform.googleapis.com`. In Python:

```python
from anthropic import AnthropicVertex

client = AnthropicVertex(project_id="MY_PROJECT_ID", region="europe-west1")
```

The upgrade conflicts with that setup. Regional endpoints, whether `"europe-west1"` or `"us-east5"`, serve only Claude Sonnet 4.6 and earlier models. Moving to Claude Sonnet 5.6 means changing the region value to `"global"` or to a multi-region value (`"us"` or `"eu"`). Lineups also vary by region, so he should confirm his model in Model Garden first.